**I'm in-house counsel and got curious, so I'm about to run /product-legal:matter-workspace from the claude-for-legal plugin. My guess is it won't throw an error even though I never set up matters. Right?**

Correct. The `matter-workspace` skill instructs Claude to begin by reading `~/.claude/plugins/config/claude-for-legal/product-legal/CLAUDE.md` and checking its `## Matter workspaces` section. When `Enabled` is `✗`, the skill doesn't run, and Claude is told not to raise an error, because the disabled state is the expected one for in-house users. Instead, Claude is directed to explain that matter workspaces, which keep each client's context separate, are off. For anyone who actually works across multiple clients, it suggests re-running the setup interview and selecting a private-practice setting:

```
/product-legal:cold-start-interview --redo
```